With the latest Claude models, the amount of thinking is chosen by the model, and the developer influences it through the effort parameter. On Claude Sonnet 5.6, Claude Opus 5.6 and Claude Fable 5.2 this behavior is always on. Claude Haiku 5.5 supports the same behavior without the always-on designation. The name of this feature is adaptive thinking.